`VITE_AUTH_ENDPOINT` and `VITE_SDK_KEY` are the two environment variables that the Zoom Meeting SDK Web skill (`zoom-meeting-sdk-web`) defines for a React app built with Vite. The skill belongs to the partner-built Zoom plugin in Anthropic's knowledge-work-plugins repository. Both variables live in a `.env.local` file. The first holds the URL of the auth server, shown on port 4000 in the template, and the second holds the SDK key.

```bash
# .env.local
VITE_AUTH_ENDPOINT=http://YOUR_AUTH_SERVER_HOST:4000
VITE_SDK_KEY=your_sdk_key
```

```tsx
const authEndpoint = import.meta.env.VITE_AUTH_ENDPOINT;
const sdkKey = import.meta.env.VITE_SDK_KEY;
```